**How much of MCP does a typical project implement?**

A developer planning a Model Context Protocol (MCP) integration usually has to write half of the architecture, not all of it. The choice comes down to which role the project plays: offering a service that others connect to, or connecting to services that already exist. The first role is the MCP server and the second is the MCP client. Real-world work normally covers either the client or the server rather than the pair.